# Worked example: a Claude Desktop Code session in WSL under `allowedWorkspaceFolders`

A developer wants to run a Code session on a repository at `~/src/app` inside a WSL distribution. The organization sends `allowedWorkspaceFolders` from the Enterprise Admin Console. That key produces the filesystem sandbox for shell commands in Code sessions; its counterpart, `allowedEgressHosts`, produces the network sandbox. The administrator works through four requirements.

**1. Version.** Claude Desktop releases before 19.28495.1 refuse every WSL session while `allowedWorkspaceFolders` is set, so the developer's installation must not be older than that.

**2. Folder.** The session can start only in a folder that a list entry names inside the distribution, or somewhere beneath it. An entry of this kind begins with `/` or `~`. The administrator adds `~/src`. In such an entry `~` stands for the home of the distribution user, so `~/src/app` lies below a named folder and qualifies. A project in `/opt/tools` would not qualify through this entry.

**3. Packages.** Both `bubblewrap` and `socat` have to be present in the distribution itself.

**4. Machine policy.** Because the list arrived from the Enterprise Admin Console, machine policy (`HKLM`) must set `disableWslSessions` to `false`. A list sent by a bootstrap server carries the same requirement.

One more check is worthwhile if the organization also uses Claude Code managed settings. Those settings can replace the sandbox, and other policy values, that Claude Desktop supplies.